**Rules and their reasons: running an MCP tunnel through a forward proxy in Claude Enterprise**

Several rules for sending the tunnel stack's traffic through a network's HTTP forward proxy have a stated cause. The table pairs each with it. `mcp-proxy` is the stack's own proxy, and CA stands for certificate authority.

| Rule | Reason |
| --- | --- |
| Skip `NO_PROXY`. | The forward proxy carries connections to Anthropic and nothing else. |
| On Helm, put no credentials in the `HTTPS_PROXY` address. | The value is stored in the pod spec and in the Helm history. |
| On a running stack with the Helm chart's egress policy, add the proxy's `cidr` and `port` under `networkPolicy.egress.mcpServers`, and change `anthropic` only in a second egress policy change. | A new `anthropic` value can drop the connections of the old pods. |
| Revoke the setup token after setup when the proxy inspects all connections. | The proxy can then read the connect token and tunnel hostnames as well as the setup token, and both tokens together permit impersonating the stack's proxy. |
| Treat the setup token as exposed to any TLS-intercepting proxy. | The proxy can read it under either inspection choice, and its holder can add or revoke a CA on the tunnel. |
| Don't expect inspection to show MCP content. | Requests and responses sit in a second TLS session, from Anthropic to `mcp-proxy`, within the inspected connection. |

Three further rules are plain settings. `HTTPS_PROXY` goes on both the setup component and the tunnel client, with an address that opens with `http://`, for example `http://proxy.example.corp:3128`. `HTTP_PROXY` is not set. A proxy that requires credentials is best handled by a rule that passes the stack without them.